**Q: I've got a Cook County case and I've read the statewide rules carefully. Does Claude's law school clinic plugin flag anything else to check before I trust a deadline?**

It flags local rules. The computation-of-time reminder in `legal-clinic/references/plausibility-bands/IL.md`, the Illinois deadline-range file in Anthropic's Claude for Law School Clinics plugin, says of local rules: "Always confirm." It singles out the Circuit Court of Cook County, which it says has its own General Orders and local rules, separate from the statewide Illinois Supreme Court Rules. For your matter, that means confirming the Cook County General Orders and local rules in addition to the statewide rules you have already read.